**I'm new to this. What does the sample Claude Desktop bootstrap server actually send back once a user passes the checks?**

The bootstrap server is your endpoint that hands each user a JSON configuration. In the reference Node.js handler, two profiles share a base of gateway settings:

```js
const BASE = {
  inferenceProvider: "gateway",
  inferenceGatewayBaseUrl: "https://YOUR_GATEWAY_HOST",
  inferenceGatewayAuthScheme: "bearer",
};
const PROFILES = {
  default: { ...BASE, inferenceModels: ["claude-sonnet-5"] },
  power: {
    ...BASE,
    inferenceModels: ["claude-opus-5", "claude-sonnet-5"],
    allowedEgressHosts: ["pypi.org", "registry.npmjs.org"],
  },
};

// roles comes from the verified token's payload.roles
const profile = roles.includes("cowork-power-user")
  ? PROFILES.power
  : PROFILES.default;
return res
  .status(200)
  .json({ ...profile, expiresAt: Date.now() + 3600_000 });
```

Callers with the `cowork-power-user` role receive `power`, which adds `claude-opus-5` and two egress hosts. Other entitled callers receive `default` with `claude-sonnet-5` only. Either way the status is `200`, and `expiresAt` is set one hour ahead.